**"Context anxiety" in Sonnet 4.5**

"Context anxiety" is the name Anthropic used for a behavior it saw in Sonnet 4.5, running in an agent that Anthropic built for long-horizon tasks. The model would wrap up prematurely as it sensed the context limit approaching. Anthropic responded by adding resets that cleared the context window. With Opus 4.5 the behavior was gone, and the context resets had become dead weight in the agent harness, the scaffolding around the model.